Family-history research sessions run for hours, so a genealogy assistant on Claude Fable 5.1 swaps old turns for a summary written by the app's own code. After every swap, the model's earlier reasoning about disputed birth records disappears.

Claude Fable 5.1 has preserved thinking: each `thinking` block's `signature` records the top-level `system` prompt, the `tools` and every earlier message, and the Claude API requires a match when the transcript returns. Client-side compaction rewrites earlier turns, so it fails that match.

Shrinking the history on the server avoids this. The check compares the conversation as the app sent it, so the API's own threshold compaction and context editing never count as edits. On-demand compaction is also a shape the check honours, in beta as `compact-2026-09-04`. Without that beta, keep-tail and background compaction have no natural append-only form.